Imani runs several Claude Code workers side by side in a disposable VM, with a team of agents in split panes. The session she launched by hand deletes its working directory without asking, while the teammates get prompted or denied for the same kind of command.

She had exported `CLAUDE_CODE_EVEN_MORE_DANGEROUSLY_SKIP_PERMISSIONS=1`, which in `bypassPermissions` mode on Claude Code v2.1.311 or later skips the prompt for Bash `rm` and `rmdir` on critical paths. Sessions that Claude Code starts on her behalf begin without that variable. That covers background sessions, agent team teammates in split panes, and sessions created by a Remote Control server. All of them keep the usual prompt or denial.

For unprompted removals, Imani starts `claude` from her own shell. She should do so only in an isolated environment she can afford to lose, because `rm -rf ~` can then run unasked.